Grace keeps her team's reusable prompts in folders, one per area of the product. After an update, a colleague tells her that typing the short name of the component prompt no longer matches what the tool lists.

The change came in Claude Code 1.0.45 and concerns custom slash commands, which in her project are Markdown files under `.claude/commands`. That release restored namespacing in command names based on subdirectories, so the folder name became part of the command name, joined by a colon. Take this file:

```
.claude/commands/frontend/component.md
```

From 1.0.45 its command was named as follows, not `/component`:

```
/frontend:component
```

Grace updates the team's notes so that commands kept in subdirectories are written with the folder prefix, as in `/frontend:component`.